**Our Managed Agents agent reads tickets that customers write, and it can also run commands without asking anyone. A teammate says that's a bad combination. Is it?**

Your teammate is right. The recommendation for Claude Managed Agents (beta) is that an agent reading untrusted input holds no tool on `always_allow` that does any of the following:

- writes files
- runs commands
- changes records

`always_allow` is a value of `permission_policy`, the per-tool setting that governs approval. To apply the rule, look at which tools and credentials the agent holds when it reads the untrusted text. Disable any powerful tool it doesn't need, and move the rest off `always_allow`. Where relayed end-user text alone should not trigger a tool, set that tool to `always_ask`.